Before approving a new internal chatbot, a platform lead asks how the TypeScript app will prove its identity when it calls Claude on Microsoft Azure. One teammate assumes a secret key, and another prefers the company's Microsoft sign-in system.

Both work with the Anthropic SDK for Microsoft Foundry (`@anthropic-ai/foundry-sdk`), the library for the Claude API via Microsoft Azure AI Foundry. Its `AnthropicFoundry` client accepts an API key through the `apiKey` option. As an alternative to a key, it accepts Azure AD (Microsoft Entra) authentication through the `azureADTokenProvider` option, which is offered for enhanced security.

```ts
import { AnthropicFoundry } from '@anthropic-ai/foundry-sdk';
import { getBearerTokenProvider, DefaultAzureCredential } from '@azure/identity';

const keyClient = new AnthropicFoundry({
  apiKey: process.env.ANTHROPIC_FOUNDRY_API_KEY,
  resource: 'example-resource',
});

const entraClient = new AnthropicFoundry({
  azureADTokenProvider: getBearerTokenProvider(
    new DefaultAzureCredential(),
    'https://ai.azure.com/.default',
  ),
  resource: 'example-resource',
});
```

In each case `resource` holds the Foundry resource name.